**Which unit and which time span do a spend summary's numbers use?**

A limit of `"50000"` in a Claude API spend summary can't be interpreted without knowing the money unit and the time span. The unit comes from the organization's billing currency, given as an ISO 4217 code such as `"USD"` in the `currency` field; it governs `amount` as well as `period_to_date_spend`. The time span that the effective limit and spend are reported for is in `period`. These two fields belong to the `SpendSummary` object.